**Verifying that 30-day retention took effect**

A page reload is the check. If the Claude Console Data retention page shows **Standard data retention** selected for the workspace after reloading, that workspace's requests to Covered Models (Claude models, such as Claude Fable 5.1, that require 30-day retention) succeed. Reaching that state in a legacy zero data retention organization takes two actions after choosing the option: clicking **Save**, then reviewing and accepting the workspace's data retention terms in the confirmation dialog that follows. The first action without the second leaves retention off.